**I assumed the Smartling MCP server uses glossaries only behind the scenes during translation. Is there no way to look at them directly?**

There is a way. Besides applying a glossary and style guide when it translates text, the Smartling MCP server from the Claude plugin marketplace can look these resources up. The lookup covers four kinds of material: glossaries, style guides, translation memory and linguistic packages. The plugin's listing gives the purpose as checking terminology and brand voice, so a user who wants to confirm a term or the brand's voice can ask from the AI assistant.